A new hire at a solar-installation quoting company is reviewing a design for keeping installers' retained Claude conversations in storage the customer controls. The product runs on Amazon Bedrock, yet the design mentions workspaces throughout, and she wants a list of what to correct.

The feature is Enterprise Frontier Safeguards (EFS). The EFS pages linked from the Amazon Bedrock platform guide describe Claude Platform, and five things change on Amazon Bedrock:

- A workspace with EFS on becomes the end customer's project, here one per installer.
- A workspace without EFS becomes requests sent without a project; Amazon stores and reviews those that are retained.
- Storage is set up through AWS.
- Safety Cases, raised when automated review finds possible misuse, come only as files.
- Alerts for new Safety Cases use S3 event notifications.

She can check the design against these five substitutions line by line.